A ceramics studio owner has two requests for the app she is building. She wants it linked to the outside service she has chosen for payments, Stripe, and she wants it to look like the mockup a designer friend sent her.

Both are things users can ask Claude to do with the Bubble MCP, the beta connection that lets Claude build web and native mobile apps on Bubble. Claude can be asked to connect an app to other services, such as Stripe or the user's own API. It can also be asked to match a design, and the design may come from a Figma file or from a screenshot. If the friend's mockup is in Figma, the owner can use that file; if all she has is a picture of the screen, a screenshot serves as the reference instead.